Consider a header-only environment-variable credential in a Claude Managed Agents vault, and an update that switches header substitution off. Nothing would remain enabled, so the API answers 400. Creating a credential with both locations off fails the same way, and so does passing an explicit `null` for the object or either of its fields, which should be omitted instead. To see what a credential ended up with, read the response, which always reports resolved values for `header` and `body` under `injection_location`.